**Comparison: conventional controls and Zero Trust reshaped for agents**

Anthropic's article "Zero Trust for AI agents" (May 27, 2026) sets conventional enterprise security against what autonomous AI agents require. Zero Trust, in the article's definition, means "trust nothing, verify everything, and assume breach has already occurred." Anthropic treats that as a proven foundation but says it needs new shape for agentic systems.

**What is different about agents.** The guide lists security considerations unique to agentic systems, including tool access, autonomous decision-making, context persistence, and multi-agent coordination.

**Permissions.** According to Anthropic, traditional access controls won't prevent an agent from misusing legitimate permissions. The reshaped principles call for permissions scoped per task and for identities that are cryptographically rooted.

**Detection.** The article says monitoring needs to account for attacks designed to succeed through persistence rather than exploitation, and it calls for defensive operations that run at the speed of autonomous attackers.

**Memory.** For agents, the adapted Zero Trust principles include memory protected against poisoning.

**Threats.** The guide's description of the current threat landscape for agents includes five categories:

1. Prompt injection
2. Tool poisoning
3. Identity and privilege abuse
4. Memory poisoning
5. Supply chain attacks